During a coding course lesson on generating trivia questions in bulk, a student asks why the submit-now, collect-later option carries different data terms. The instructor built the class project around that option and wants an accurate explanation for the next session.

The project uses the Message Batches API on Claude Platform, which is not eligible for zero data retention (ZDR). The cause is its asynchronous design. A client submits a group of Messages requests, each one is processed independently, and the client polls for status and fetches results after processing has ended. Across that gap the server has to hold the batch's inputs and outputs, so storage is required.

The instructor can give the class the number too. Batch data is retained for up to 29 days, counted from batch creation. A processed batch can be deleted earlier with `DELETE /v1/messages/batches/{batch_id}`.